**`server-side-fallback-*` beta values in the Claude API**

`server-side-fallback-2026-06-01` and `server-side-fallback-2026-07-01` are the two betas that enable the `fallbacks` parameter, which re-runs a request refused on policy grounds on another model within the same call. The array form of `fallbacks` works under either beta. The scalar form, `fallbacks: "default"`, needs `server-side-fallback-2026-07-01`. Any other `server-side-fallback-*` value returns a 400 error. This Python SDK call uses the array form:

```python
response = client.beta.messages.create(
    model="claude-fable-5-2",
    max_tokens=16000,
    betas=["server-side-fallback-2026-07-01"],
    fallbacks=[{"model": "claude-opus-4-8"}],
    messages=[{"role": "user", "content": "..."}],
)
```